**Namespace authentication requirements in the MCP Registry**

Namespace authentication is a requirement for anyone publishing to the MCP Registry, the official metadata repository for public Model Context Protocol (MCP) servers, currently in preview. A namespace is the reverse DNS portion of a server name, as in `io.github.username/server` or `com.example/server`. Publishers must verify ownership of theirs through a GitHub, DNS or HTTP challenge. The requirement prevents arbitrary spam submissions and is one of several spam prevention mechanisms that the registry uses.